Sending Claude's earlier reasoning back on a later turn comes with one rule: the opaque string attached to that reasoning goes back exactly as it arrived. A PHP tutoring app that replays previous turns, thinking blocks included, has to keep that string character for character. The Anthropic PHP SDK puts it in `$block->signature`, next to the reasoning text in `$block->thinking`, and both are properties of the class `Anthropic\Messages\ThinkingBlock`.